**Can a terminated thread be woken up with another message? And should I clean up workflow threads myself?**

No on both counts. In Claude Managed Agents (beta), `session.thread_status_terminated` means that the thread accepts no further input. That separates it from `session.thread_status_idle`, where the thread has finished its turn and is awaiting input.

Termination has several causes. The thread may have been archived, or it may have hit an unrecoverable error. An advisor thread also terminates when its consultation ends, which is its ordinary finish. As for cleanup, the server archives a workflow run's threads itself, so your code doesn't need an archiving step for them.